**One deny rule for every MCP tool, or for every tool**

Blocking all MCP tools in a Claude Agent SDK session doesn't require listing each server or tool separately, because deny rules accept wildcard patterns on tool names. A single pattern, `"mcp__*"`, reaches every MCP tool no matter which server provides it. The broader pattern `"*"` reaches every tool of any kind. These tool-name globs belong in the deny option, which Python calls `disallowed_tools` and TypeScript calls `disallowedTools`, for example `disallowed_tools=["*"]`.